An analyst at a drug discovery company has samples that sat too long before processing, and she needs to remove dying cells. She asks whether the loose cutoff she used for total reads will do.

The scverse QC guidelines in the single-cell-rna-qc skill, from Anthropic's bio-research plugin, call for something stricter. For mitochondrial percentage (MT%, the share of counts from mitochondrial genes) they recommend 3 MADs, or Median Absolute Deviations from the median, compared with 5 for count depth, because high MT% strongly indicates dying cells. The calculation uses raw percentages, not log-transformed ones. The guidelines combine this with a hard threshold of 8% mitochondrial content, an additional filter beyond MAD-based detection that they describe as a conservative cutoff working across most tissues. If her samples contain metabolically active cell types, she should raise that hard threshold to 10-15%.